`activeConnections` is the map that the Zoom Plugin's RTMS reference uses to enforce one connection per stream. Zoom RTMS permits only a single connection for a given stream, so a second connection with the same stream ID kicks out the first. The sample code checks the map before it connects and records the socket afterwards:

```javascript
if (!activeConnections.has(streamId)) {
  connectToRTMS(serverUrl, streamId);
  activeConnections.set(streamId, ws);
}
```